# Line by line: a Python Lambda function that calls Claude with its IAM identity

Workload Identity Federation (WIF) lets an AWS workload authenticate to the Claude API by exchanging an OIDC identity token signed by AWS. The program below uses the Anthropic Python SDK and `boto3`, and it obtains that token from AWS Security Token Service (STS).

```python
import os

import anthropic
import boto3
from anthropic import WorkloadIdentityCredentials


def get_sts_web_identity_token() -> str:
    sts = boto3.client("sts", region_name="us-east-1")
    resp = sts.get_web_identity_token(
        Audience=["https://api.anthropic.com"],
        SigningAlgorithm="RS256",
        DurationSeconds=300,
    )
    return resp["WebIdentityToken"]


client = anthropic.Anthropic(
    credentials=WorkloadIdentityCredentials(
        identity_token_provider=get_sts_web_identity_token,
        federation_rule_id=os.environ["ANTHROPIC_FEDERATION_RULE_ID"],
        organization_id=os.environ["ANTHROPIC_ORGANIZATION_ID"],
        service_account_id=os.environ["ANTHROPIC_SERVICE_ACCOUNT_ID"],
        workspace_id=os.environ.get("ANTHROPIC_WORKSPACE_ID"),
    ),
)

message = client.messages.create(
    model="claude-opus-5-6",
    max_tokens=1024,
    messages=[{"role": "user", "content": "Hello from AWS"}],
)
```

**The STS client.** Only regional STS endpoints serve `GetWebIdentityToken`, so the client is pinned to `us-east-1`. When an STS client claims that the operation does not exist, set a region and confirm that the installed AWS SDK version includes the API.

**The token request.** `Audience` is a list holding `https://api.anthropic.com`. The call asks for an `RS256` signature and a duration of 300 seconds, and the token comes back under the `WebIdentityToken` key.

**The provider.** `identity_token_provider` receives the function itself, with no parentheses. Since this option takes a token provider, the SDK goes back to STS at every refresh.

**The identifiers.** The federation rule, organization and service account IDs are read with `os.environ[...]`, while the workspace ID is read with `os.environ.get(...)`. All four go to `WorkloadIdentityCredentials`, which is passed as the client's `credentials` argument.

**The request.** Once the client exists, nothing about calling the model is special to AWS. `client.messages.create` sends an ordinary request, here to `claude-opus-5-6` with `max_tokens=1024`.